**The `httpx2` layer beneath the `anthropic` Python SDK 1.x**

Version 1.x of the `anthropic` Python SDK moved its HTTP layer from `httpx` to `httpx2`, a maintained fork. The move shows up in programs that configure transports or proxies, or that send low-level requests through the client.

The first visible effect is in type names. The SDK's own transport and proxy names were removed, and code now imports the equivalents from `httpx2`:

| 0.x name | 1.x name |
|---|---|
| `anthropic.Transport` | `httpx2.BaseTransport` |
| `anthropic._types.AsyncTransport` | `httpx2.AsyncBaseTransport` |
| `anthropic.ProxiesTypes` | `httpx2.Proxy` |
| `anthropic._types.ProxiesDict` | `httpx2.Proxy` |

The second effect concerns the low-level request methods: `client.get`, `client.post`, `client.put`, `client.patch` and `client.delete`. In 1.x, whatever is passed as `body=` is serialised to JSON, without exception. A payload that must travel unchanged goes through `content=`, which takes raw `bytes` and also iterators for streaming uploads. A single 0.x line can therefore need two edits, one to the argument and one to the response type:

```python
# 0.x
client.post("/v1/example", body=b"raw payload", cast_to=httpx.Response)

# 1.x
client.post("/v1/example", content=b"raw payload", cast_to=httpx2.Response)
```

Not every renamed identifier leaves the `anthropic` package. Two stay inside it under new names. The beta block type `anthropic.types.beta.BetaBase64PDFBlockParam` is now `anthropic.types.beta.BetaRequestDocumentBlockParam`, an identical type, and the constant `READ_MAX_BYTES` in `anthropic.lib.tools.agent_toolset` is now `DEFAULT_MAX_FILE_BYTES`. The old names are gone, so imports and every reference need updating.